**Q: My understanding is that Claude came into Montgomery County Food Bank through the marketing manager, not as a top-down call from the CEO. Is that right?**

Yes. Jay Martin, the food bank's Marketing and Communications Manager, was an early adopter of Claude. When Claude Opus 4 arrived, he saw capability climbing quickly and told President and CEO Scott Burns, and the food bank then signed up for a nonprofit license. In the Claude customer case study, Martin described his experience this way: "It felt like having a coworker I could explain the mission of the food bank to and not have to re-explain."